The MCP Infrastructure Working Group builds and maintains the Model Context Protocol project's shared infrastructure and automation, and one of its initial deliverables is written material. The group plans to document three things: the infrastructure that already exists, the owners of that infrastructure, and the tasks that remain manual. The charter lists this item alongside the group's automation and service improvement work.